**Q: A friend told me that Claude's Reflect recap is basically just a list of the subjects I chatted about that month. Is that all it shows?**

No, topics are only one part of it. Reflect, the monthly recap that the Claude changelog announced in beta on July 9, 2026, covers three things. It shows which topics took your time. It reports the day and the hour when you were most active. It also offers a few observations about the way you work with Claude. The changelog's short summary of these contents is "your topics, busiest day, and working patterns."